Kept turns, in on-demand compaction on the Claude API (beta `compact-2026-09-04`), are the turns that stay in the history after the earlier messages are replaced by a signed `compaction` block. They have to come directly after the messages that were summarized. That adjacency requirement is the reason a compaction request contains exactly the `messages` of a request already sent, with none added and none left off.